**Dropping the code that repositions cache markers**

Teams that cache conversations on the Claude API by hand write logic like `messages[-1].content[-1].cache_control = {"type": "ephemeral"}`, which tags the last content block of the newest turn on every request. The goal is for each request to read the prior dialogue from the prompt cache. The same result is available with no such bookkeeping, which makes it the right default for ordinary back-and-forth conversations: send `cache_control` as a top-level request field, where supported. That mode is automatic caching.